One driver instance for Anthropic's beta browser toolset (Python and TypeScript SDKs) can serve several tool runner runs. The runner leaves the toolset open after a run ends, so the same instance can be passed again. Close it once all runs are complete. Below, `ExampleBrowser` is a made-up provider class and `client` is an `Anthropic` client.

```python
tasks = ["Open example.com and tell me its heading.", "Open example.com and list its links."]
with ExampleBrowser() as browser:
    for task in tasks:
        runner = client.beta.messages.tool_runner(
            model="claude-opus-5-6",
            max_tokens=1024,
            tools=[browser],
            messages=[{"role": "user", "content": task}],
        )
        for message in runner:
            print(message)
```